A graduate student in linguistics submitted a large group of requests to Claude before lunch. He wants a script to check repeatedly whether the job has finished, and he wonders whether asking over and over could cause trouble.

The job is a Message Batch, the Claude API's term for a set of Message creation requests sent together. The endpoint that answers his question is Retrieve a Message Batch:

```
GET /v1/messages/batches/{message_batch_id}
```

He puts his batch's ID in place of `{message_batch_id}`. This endpoint is idempotent, which means that repeating the call has the same effect as making it once. It can be used to poll for Message Batch completion, so his script can call it again and again until the batch is complete.